"Can a teacher close the laptop on Friday and finish the draft on Monday?" asks the product manager of a lesson-planning app. Semester plans written by `claude-opus-5-5` sometimes pause partway. The developer wants to save the pause point in a short database column and perhaps adjust a few settings before continuing.

The app relies on Resumable Messages, a Claude API beta enabled under the header `resumption-2026-10-08`. A paused response that can be resumed returns a resumption token in `stop_details.resumption`, with the type `available`, and a later request resumes the turn.

Three documented limits bear on this design. The token has a lifetime, which determines whether a weekend gap works. Its size determines the column to use. There are also rules on which request fields can change, and those govern the settings idea. Anthropic's reference on Resumable Messages requests and limits covers all three, so the developer should check it before fixing the schema.